# A conversation about adding refresh tokens after launch

Two engineers discuss their integration with Claude Platform OAuth, a Beta Service that might not be suitable for production use.

**Priya:** Our token responses never include a `refresh_token`. We request `billing:attribution` alone.

**Tomas:** That scope is valid alone. It gives us a connection for billing a customer's Claude organization for the Claude API requests they direct us to make. A refresh token comes back only when the customer approved `offline_access`.

**Priya:** Can we ask for `offline_access` by itself, as an add-on?

**Tomas:** Not on a billing connection, where it must travel with `billing:attribution`. We would send `billing:attribution offline_access`, and not the deprecated `org:billing_attribution`.

**Priya:** What happens to the access token we already hold?

**Tomas:** The scopes differ and the user profile is the same. Once the customer approves and we exchange the code, the new connection replaces the earlier one, and the earlier tokens are revoked, current access token included. We save the `connection_id` at that moment, since refreshes don't return it.

**Priya:** What else revokes tokens?

**Tomas:** An unlink by the customer or by us, revoking one of the connection's tokens at the revocation endpoint, resending a replaced refresh token more than 30 seconds later, and archiving the workspace the tokens run in.

**Priya:** Which workspace is that?

**Tomas:** Our app's default workspace, which the API names `connection_token_workspace_id`. The access token authenticates there as our operator service account, while its requests to `/v1/messages` and `/v1/chat/completions` are billed to the connection's customer. It works on a specific list of endpoints only, and any endpoint outside that list refuses it.